A roster spreadsheet for a Claude Enterprise organization can be filled from the Admin API's member listing. An identifier column takes `id`, with values such as `user_01AbCdEfGhIjKlMnOpQrSt`, and the other columns take `email`, `name`, `role` and `added_at`. Every record also has a `type` of `"user"`. The paging fields `has_more`, `first_id` and `last_id` belong to the top level of the response rather than to any member. The member records themselves are the elements of the array named `data`.